Keeping all three implementations of a commerce agent open while you evaluate them calls for a platform that each one supports. In Claude for commerce, Anthropic's open-source shopping and merchant agent blueprint, that platform is the Claude API, which serves the Messages API, Claude Agent SDK, and Claude Managed Agents paths alike. A team that wants traffic to pass through its own gateway has a smaller choice and should look at the Messages API runtime or the Agent SDK runtime, the two that include gateway routing.